**Show me the pattern for defining tools with `beta_tool` and collecting them. Is a special registry needed?**

A plain Python list is enough. In the Claude Cookbook's November 24, 2025 compaction recipe, which uses the Anthropic Python SDK, you import the decorator, place `@beta_tool` above a function that has a docstring, and gather the decorated functions in a list:

```python
from anthropic import beta_tool

@beta_tool
def get_next_ticket() -> dict:
    """Retrieve the next unprocessed support ticket from the queue."""
    ...

tools = [get_next_ticket]
```

The recipe's full list holds seven functions, beginning with `get_next_ticket` and `classify_ticket`. The decorator passes each function's arguments and docstring to Claude as tool metadata. The list is then handed to the beta tool runner, `client.beta.messages.tool_runner`, as `tools=tools`.